# Handover note: the Go job that summarizes meeting notes

You are taking over the job that sends meeting notes to Claude and stores the owner and next step. It relies on structured outputs, specifically JSON outputs, which make Claude answer with JSON that follows a schema. Here is the core of it:

```go
type FollowUp struct {
	Owner    string `json:"owner"`
	NextStep string `json:"next_step"`
	Urgent   bool   `json:"urgent"`
}

func main() {
	client := anthropic.NewClient()

	var item FollowUp
	_, err := client.Beta.Messages.New(context.Background(), anthropic.BetaMessageNewParams{
		Model:     anthropic.ModelClaudeOpus5_6,
		MaxTokens: 1024,
		Messages: []anthropic.BetaMessageParam{
			anthropic.NewBetaUserMessage(anthropic.NewBetaTextBlock(
				"Extract the follow-up: Priya will send the draft budget. It is urgent.",
			)),
		},
		OutputConfig: anthropic.BetaOutputConfigParam{
			Format: anthropic.BetaJSONOutputFormatParam{Schema: &item},
		},
	})
	if err != nil {
		panic(err)
	}

	fmt.Printf("%#v\n", item)
}
```

You will notice that the first return value is discarded. The Claude Go SDK builds the JSON schema from `FollowUp`, transforms it, and unmarshals the response into the variable whose pointer sits in `Schema`, so the data is already in `item`.

When you add a field, give it a `json` tag as the existing ones have, in the way `NextStep` carries `json:"next_step"`.

The `Beta` in all those names is deliberate, because passing a struct as the schema is in beta for Go. If we decide to use the stable `client.Messages.New`, the struct has to be replaced in the request by a raw JSON schema.

One difference matters if another team copies this type into its own language. The helpers in TypeScript (`zodOutputFormat()`), C# (`Create<T>()`) and PHP (`StructuredOutputModel`) transform the schema, as Go does. The Java SDK does not transform it, and its local validation rejects constraints that the API does not support.